**In our support bot, Claude Sonnet 5.6 is the configured model, and I've been resetting to it after every fallback. A colleague says that's backwards. Who's right?**

Your colleague has the recommended approach. After Claude Sonnet 5.6 declines a request and a fallback model such as `claude-sonnet-5-5` answers it, the following turns should go to that fallback model. The rule on Claude Platform is to keep the conversation on whichever model answered.

How that happens depends on the way you fall back. Server-side fallback handles it through sticky routing, and client-side fallback handles it through its fallback state. If your bot runs its own retry, your code has to keep sending the conversation to the model that gave the answer, so remove the reset.